**Q: I'm new to this and can't find where to point Claude Desktop on 3P at our Google-billed Claude service. Where do I click, and what do I type?**

The service you want is listed as Claude Models on Google Cloud (Anthropic managed), the Claude API run by Anthropic and billed through Google Cloud. Before touching the app, set up your authentication method on that device: in-app Google sign-in, gcloud sign-in, a credentials file or a helper script.

Then open **Developer > Configure Third-Party Inference…**. Under **Connection**, choose **Claude Models on Google Cloud (Anthropic managed)** for **Inference provider**, and complete two fields, **Google Cloud project ID** and **Claude workspace ID**. After that you pick the **Credential kind** that matches your method.